Which license covers the server software that you download to run Claude Managed Agents yourself? The answer is at https://www.anthropic.com/legal/self-hosted-managed-agents-license. In self-hosted Claude Managed Agents, the server serves the API, runs the agent loop, and stores agents, sessions, and session history on your infrastructure. The agreement that licenses this software is called "Software License Agreement: Claude Managed Agents Server".